Only two of the Zoom Windows Meeting SDK's Windows-only controllers extend to Level 3 of the SDK's singleton tree; the others end at Level 2. In the singleton hierarchy guide of the partner-built Zoom plugin (Anthropic's knowledge-work-plugins repository), the Custom UI interface `ICustomizedAnnotationController` is reached through `IAnnotationController`. The other Level 3 interface in this group, `ICustomImmersivePreLayoutHelper`, is reached through `ICustomImmersiveController`.